A reasonable possibility that research procedures may have caused an incident, experience or outcome is enough to satisfy the relatedness criterion for an unanticipated problem. The harm at stake can be physical, and it can also be psychological, economic or social. Both clarifications belong to the Office for Human Research Protections (OHRP) definition presented in FDA-Clinical-Protocol-Template.md, an asset of the clinical-trial-protocol skill in anthropics/healthcare, where the reasonable-possibility standard is what the term "possibly related" means.